**How Claude Science updates on Windows, and how administrators stop the check**

On Windows, a new version of the Claude Science desktop app is found by a background check and announced with **Update available**, and **Restart to update** completes the install. An administrator who handles distribution of the app can switch that check off in `config.toml`, using the `auto_update` key in the `[update]` table:

```toml
[update]
auto_update = false
```

All of this describes the retired standalone app. Access to it stopped on December 16, 2026, or January 8, 2027 for Enterprise.